**Why a request for older Claude for Government audit events starts 30 days back**

A collector that asks for events beginning 60 days ago receives nothing from before the last 30 days. Its start time, passed in the `since` parameter, is handled as though it said 30 days ago. This follows from the range of the Claude for Government Compliance API, the read-only audit event endpoint, which covers only the latest 30 days of activity.